**My tool crashed with no output. What do I send Claude?**

*When our subprocess dies silently, there's no stderr, so we forward an empty string with `status: "failed"`. The Messages API answers with a 400.*

A failure has to come with a description. In the Claude Messages API, a `tool_result` marked with `status: "failed"` (the async tools field) or with `is_error: true` can't have missing or empty `content`. Either case returns ``content cannot be empty if `is_error` is true``. The message names `is_error` even when you only set `status`.

Write your own text that says what failed when the process gives you nothing:

```json
{
  "type": "tool_result",
  "tool_use_id": "<id of the tool_use block>",
  "status": "failed",
  "content": "The converter process exited without producing output."
}
```